An Organization Admin supporting a warehouse-scheduling assistant has approval to enroll in Enterprise Frontier Safeguards (EFS), in beta on Claude Platform, but can't find where to sign or how to tell that it worked.

The place to start is the Programs page in the Claude Console, at platform.claude.com/settings/programs. On the **Enterprise Frontier Safeguards** card, she clicks **Accept terms**. Should that button be missing, the alternative is the Verification Portal at portal.anthropic.com: she signs in, selects the organization, and clicks **Accept terms** there.

To confirm the result, she returns to the Programs page. An organization with access sees **Enterprise Frontier Safeguards** listed with a **Configure** button. EFS still has to be turned on separately for each workspace that should use it.